**I'm new to Claude Tag. How do I create a scheduled task, and what do I need to include so that it does what I want?**

Scheduled tasks in Claude Tag are called routines, and you create one by writing a single message to @Claude in the channel. Cover these points in that message:

- what Claude should read
- what it should look for
- what it should post
- when to run, with the day and time
- the format of the post
- what to do when there is nothing to report

Something small that you already ask for every week makes a good first try. Once the message is sent, Claude runs the work on that schedule and posts the results in the channel.